**Q: I saw something from Postman in the Claude marketplace. What is it for?**

That is Orbit by Postman API and MCP Server, a plugin listed in the Claude marketplace. Its job is API discovery, meaning it lets you find APIs by using Postman Orbit. The marketplace listing describes Postman Orbit as "an agent-friendly search API designed for AI-powered app design." That phrase is the listing's own characterization of the service. The plugin's page has an Add to Claude link, and the piece that performs the search is a component named discover, which returns API endpoints.